The Layers API of the Zoom Apps SDK builds immersive video layouts and camera overlays, as summarized by the zoom-apps-sdk skill in the partner-built Zoom plugin from Anthropic's knowledge-work-plugins repository. `runRenderingContext()` with the `immersive` view starts immersive mode, which replaces gallery view, and `closeRenderingContext()` exits it.

```javascript
// Start immersive mode - replaces gallery view
await zoomSdk.runRenderingContext({ view: 'immersive' });

// Exit immersive mode
await zoomSdk.closeRenderingContext();
```